Luis, an independent insurance broker, has a blunt, friendly way of writing, and he dreads cold emails going out under his name that sound nothing like him.

Step 3 of the grow-pipeline skill in Anthropic's Small Business plugin triggers `outreach-composer` against the prospect list he has approved. It takes the ranked prospects with their reasons and the shared voice profile, which captures how the owner writes. If no profile exists, one is built from 15 to 30 of Luis's own sent messages before a word of copy is written.

The output is a grounded sequence for each prospect. The first message runs under 120 words, and every touch carries a fresh reason to exist. The copy is also run against a check that the skill calls the slop test before Luis sees it.